A developer who wants to create a custom agent skill from code, or manage custom skills that already exist, sends requests to the `/v1/skills` path of the Claude API. Both `POST /v1/skills` and `GET /v1/skills` are available there, under the base URL `https://api.anthropic.com`. These endpoints for creating and managing custom agent skills form the Skills API.